**Isn't lazy consensus just a way for MCP group decisions to slip through with no record and no chance to object?**

SEP-2149 describes it the other way on both counts. That proposal, created 2025-01-15, set governance rules for Model Context Protocol (MCP) Working Groups and Interest Groups and made lazy consensus the default decision method. On record keeping, it says lazy consensus documents decisions through its announcement/deadline structure. On objections, it says the method preserves blocking rights for substantive concerns, so a real problem with a proposal can still stop it.

For decisions that are contested or high-impact, SEP-2149 reserves voting. Because the SEP is Final, it stands as a historical record of the accepted design, without any later process changes.